**Trajectory Labs evaluation: attack target and effort settings**

The Trajectory Labs prompt injection evaluation, commissioned by Anthropic to test models in Claude Code and Codex as of July 17, 2026, optimized its attacks against Claude Opus 4.7. That model is not in the reported set, so every model in the evaluation met the attacks as unseen. Reasoning effort differed by model. GPT-5.6 Sol was run on "max" to test performance at its highest level of reasoning, and all Claude models were run on high effort.